Three things change in text editor tool code during a migration from Claude Opus 4.1 to Claude Opus 5.6. First, whatever uses the `undo_edit` command has to be removed. Second, the old name `str_replace_editor` goes away. Third, the old type `text_editor_20250124` is replaced, since Claude Opus 5.6 takes just one version of this tool. The resulting Python declaration names the tool `str_replace_based_edit_tool` and sets the version to `text_editor_20250728`:

```python
tools = [{"type": "text_editor_20250728", "name": "str_replace_based_edit_tool"}]
```